**Briefing: Drift Issues Found in Zoom's CRM-Sample**

*Subject:* Zoom's CRM sample application, hosted at https://github.com/zoom/CRM-Sample.

*Reviewer:* the Zoom plugin, a partner-built Claude plugin in the anthropics/knowledge-work-plugins GitHub repository, whose phone skill records the findings in `crm-sample-validation.md`.

The review lists four problems under the heading "Contradictions and drift issues found". Drift here means that code, documentation and API shapes have fallen out of step with one another.

**Response shape.** The sample still mapped its response through `data.call_logs`. The review calls this a legacy shape and notes that the migration docs push toward the call history and call element shapes.

**Setup documentation.** The README and the repository disagreed about a filename. The README named `.env.example`, whereas the repository shipped `.env.sample`.

**Routing.** The middleware matcher and the route naming did not agree, with `/call-log` set against `/call-logs`. In addition, the `/api/calls/[id]` route, which the modal relies on, was absent.

**Displayed data.** Some screens held hardcoded demo records next to live API calls. A record shown on such a screen might therefore be fixed demo content and not something returned by an API.

The first finding concerns the sample's relationship to Zoom's migration documentation. The other three are internal to the repository: a README out of line with the files, route names out of line with each other, and demo data mixed with live data.